Async tools are intended for custom tools on the Claude Messages API whose work takes minutes. Three typical candidates are a test run, a build, and a job on another system. For each, the application replies to Claude's call immediately with a `tool_result` block marked `status: "running"`, then sends the outcome once the work is done. A tool that returns in seconds is simpler to answer with an ordinary result.